**Keeping rollup discovery compact and user-guided**

Small context is an explicit goal when Claude analyzes a TRES Finance organization's sub-transactions for rollup candidates, so it is told to rely on aggregations instead of pulling complete result sets. Where queries can run side by side, it should issue them in parallel. If the user has said how transactions ought to be clustered, that input should shape the dimensions it picks. These directions come from tres-rollup-rules, a skill in the TRES Finance plugin for Claude Code.